# Worked example: one email domain, two Claude Console organizations

A company runs two Claude Console organizations, Research and Support, and neither has single sign-on (SSO) enabled. Both owners have example.com addresses, so example.com shows up on each organization's **Domains** list on the Security page without anyone adding it. An Admin in each organization has toggled **Discoverable** on for that domain, which enables organization discovery, the feature that lets new sign-ups find their company's organization by business email.

Research uses "Approve automatically" for join requests. Support uses "Require admin approval."

**Priya signs up with priya@example.com.** Her address matches a discoverable organization, so the sign-up flow presents the option to join. Because both organizations share the domain and both are discoverable, she sees Research and Support and chooses between them. She picks Research and is added at once. She can immediately reach the workspaces and resources that her role permits.

**Tomas signs up with tomas@example.com.** He sees the same two organizations and selects Support. His request goes to the admin, who reviews join requests one by one. Tomas isn't a member until an admin approves, so he chooses to continue with a personal account until the request is approved or denied.

**Mei signs up with mei@example.com.** She is offered the option to join as well, but she doesn't take it and continues with a personal account.